**Decision guide: setting the workspace for a federated Anthropic token**

Workload Identity Federation (WIF) exchanges an identity provider's JWT for a short-lived Anthropic token, and each token is scoped to a workspace. These questions settle how to name that workspace.

**How many workspaces is the federation rule enabled for?** With exactly one, the setting is optional: leave it out and the server picks the rule's sole enabled workspace. With more than one, or with all workspaces, you must name one. A direct call to `POST /v1/oauth/token` uses the `workspace_id` field, and the Anthropic SDK reads `ANTHROPIC_WORKSPACE_ID`. Both take a tagged ID of the form `wrkspc_...`.

**Is the target the organization's Default Workspace?** The literal `default` is accepted in both the field and the variable, but it is deprecated. Write the Default Workspace's own `wrkspc_...` ID.

**Will the workload move between workspaces?** Plan for another exchange at each move. Scope is applied when the token is minted, according to the workspace that `ANTHROPIC_WORKSPACE_ID` names, so a different workspace needs a newly minted token.

**Are you using the `ant` CLI?** Exporting the variable alone is not enough, since `ant` does not forward `ANTHROPIC_WORKSPACE_ID` into the exchange when no profile is in use. A profile is a named configuration file. Put `workspace_id` in a federation profile, then set `ANTHROPIC_PROFILE` to the profile's name.

**Do a profile and the variable both name a workspace?** The profile's explicit value holds. Environment variables only fill gaps in a loaded profile, so `ANTHROPIC_WORKSPACE_ID` supplies `workspace_id` only when the profile omits it.